Before lunch, a developer on a houseplant-care app did ten minutes of organization administration in one window. Now `ant profile list` in a window she never touched shows the asterisk beside `admin`.

That is how the `ant` CLI for Claude Platform behaves after this command:

```bash
ant auth login --profile admin --admin
```

The `--admin` flag adds the `org:admin` scope to the scopes a sign-in already requests. A usual sign-in works in one workspace, while this one can make changes across the organization, such as managing Workload Identity Federation resources through the Admin API. The sign-in also makes `admin` the active profile, and her other shells use it too. Until she switches back, clients there that rely on the active profile, `ant` included, can run as an admin.

Next time she runs `ant profile list` first, notes the asterisk-marked profile and restores it during cleanup.